**Quick in the office, sluggish on the trail**

A hiking-guide app built on Claude answers promptly at the developer's desk. Testers in the hills report long waits, especially when they ask for detailed multi-day route write-ups.

The wait is latency, the delay between submitting a prompt to a large language model and receiving its output. Several factors can affect it:

- model size
- hardware capabilities
- network conditions
- the complexity of the prompt
- the complexity of the generated response

The list gives the developer a way to investigate. Network conditions are an obvious difference between the office and a hillside. The multi-day write-ups point to a second suspect, since both the request and the response are more complex than a short trail question. Because more than one factor may be at work, it makes sense to test simple and complex requests in both locations.